**`is_error` is only for exceptions, right?**

*My understanding is that the flag on a Claude API `tool_result` means "my function ran and threw." If Claude sends arguments I reject before running anything, I assumed the flag doesn't apply.*

It applies there too. On a `tool_result` block, which is the block your code sends back to answer Claude's `tool_use` block, `"is_error": true` covers two situations. The first is an execution failure, where a client tool (one your code runs) breaks partway, as with a network error while fetching weather data. The second is an invalid call, where Claude's request is itself faulty, as when a required parameter is missing. Set the flag in both cases and describe the problem in `content`. Server tools are the exception: you never send `is_error` results for them.